**`webhook-server.md` and the Zoom plugin's meeting-lifecycle example**

`webhook-server.md`, titled the Webhook Server Example, is the file that the meeting-lifecycle example in the partner-built Zoom plugin (anthropics/knowledge-work-plugins) points to for a full webhook implementation. The meeting-lifecycle example says that webhooks are the thing to set up in order to receive Zoom meeting lifecycle events in real time. It includes its own event table, sample payload and short handler, and refers readers to `webhook-server.md` for the complete version.